**New to tool use here. I added the bash tool to a Claude API request and asked for the disk usage of a folder. All I got back was some JSON with a command in it, and nothing ran. Did I break something?**

Nothing is broken. The bash tool (`bash_20250124`) is a client tool, which means execution happens on your side and Claude never runs shell commands itself. What you received is a `tool_use` block, Claude's request naming the command it wants run. Your application takes that command, runs it in a bash session that your application owns, and sends the output back to Claude in a `tool_result` block. Until you write that execution step, no command runs.